Grace is the only IT generalist at a small engineering consultancy. She once broke a login integration on another system and shut herself out of the page that would have repaired it. She wants to avoid a repeat as she connects Claude to the company login.

Claude Enterprise's safeguard is lockout insurance: at least two members get the Owner role, one of the four built-in roles, before single sign-on is configured. A misconfigured group sync then cannot lock the admin team out of the settings that would fix it.

Her firm does not use identity provider (IdP) role mappings, so Grace should assign both Owners directly by name, not through a group. If the firm adopts role mappings later, direct assignment alone won't restore access, and those same people must be in the group mapped to Owner before the mapping is saved.